Hundreds of unread articles have piled up for a product manager, and she no longer knows which ones deserve her time. She keeps them in Reader and her highlights in Readwise. The listing for the Readwise plugin in the Claude marketplace addresses this directly. It says: "Using the exposed tools, you can trivially triage your library, organize your library, and give Claude access to every word of everything you've read." The exposed tools are the operations the plugin makes available to Claude, such as reader_list_documents, reader_move_documents and reader_add_tags_to_document. Triage here means sorting the pile by what needs attention. The promise that the work is trivial is the listing's own claim.